**HTTP 403 when listing a Claude Tag Bundle's targets**

A 403 status from the Claude API while listing the Slack channels and workspaces attached to a Claude Tag Bundle does not single out one cause, because four endpoint-specific error codes share that status. Telling them apart means reading `error.details.error_code` in the body. For the beta List Bundle Targets endpoint, those codes are `organization_level_scoped_api_key_required`, `compliance_configuration_restricted`, `claude_tag_writes_not_enabled` and `api_key_scope_missing`.